**Self-check quiz: auditing eval cases for Claude API agents**

Each question concerns an eval, a set of test cases scored by a grader, for an agent built on the Claude API. A *variant* is one model, prompt or configuration under comparison.

**1. An agent coded to call its search tool on every input scores 100% on a search eval. What is missing?**
Cases where searching is the wrong move. "Searches when it should" has to be paired with "does not search when it shouldn't". This pairing is called both-directions coverage.

**2. Is that concern specific to search?**
No. Refusals, tool use and escalation need the same treatment, because an eval that covers one side produces optimisation toward that side.

**3. A fix-the-bug case names the failing test in its prompt. What does a pass demonstrate?**
That the model can read a hint. Finding the hint was never tested. The same is true when the prompt includes the log line or the file, so audit how much of the investigation each diagnose-or-fix prompt hands over.

**4. On case 31, a clearly weaker variant beats a clearly stronger one. What is the likeliest cause?**
A bug in the case or the grader, far more often than a real inversion. Such inverted items are a smoke test and a good place for a close look.

**5. Two variants both score 0 on a case requiring retrieval, reasoning and formatting. Did they fail for the same reason?**
The score cannot say, since a break in any one of the three yields 0. Combined cases serve a headline number well enough. To learn why variants differ, test one capability per case.